**Q: Agents in the Claude for Financial Advisors plugin: where do they live, and how should they be scoped?**

Each agent is a Markdown file at `agents/<name>.md` in Anthropic's anthropics/claude-for-financial-advisors repository. The contributing guide sets two expectations for it. First, an agent has a single, narrow job. Second, it states which connectors it reads from, connectors being the links to third-party systems that the plugin declares in `.mcp.json`. An agent describes connector behaviour only in generic terms. Anything particular to one provider's system belongs in a provider file under `providers/<provider>/<job>.md`, not in the agent file.